Marcus has two Claude Code mods installed: his own and a teammate's. Both add a status line to the terminal transcript, and his text is showing up on his teammate's line as well.

Those lines are rows, added with `$.ui.place` in Claude Code v2.1.314 or later. A `ui.render` hook registered for `{ component: 'Placed' }` is called for the rows of every mod, not just its own. Matching on the row's `id` alone isn't enough either, since a different mod is free to pick the same name. The hook should compare both the plugin name and the `id`, and hand anything else on with `next(e)`:

```javascript
on('ui.render', { component: 'Placed' }, async ($, e, next) => {
  if (e.props.plugin !== $.plugin.name || e.props.id !== 'build-status') return next(e)
  const { Text } = $.ui.resolve(e)
  return Text({ children: ['Build: passing'] })
})
```